The rollout plan for a chemical supplier's internal lab-procedure assistant lists a bucket, a key and two engineers, with no line for anyone after launch. Its author assumes that Anthropic's staff will look at whatever needs reviewing while the data sits in the company's own Amazon S3 bucket.

That assumption doesn't hold for Enterprise Frontier Safeguards (EFS), in beta on Claude Platform on AWS. Keeping data in the company's bucket is called customer-owned storage, and it needs Anthropic Human Review turned off. With Human Review off, people at the supplier's own organization must review Safety Cases. Customer-owned storage isn't a step that the team can skip to avoid this work, because the customer-managed key is the only optional part of EFS setup. The plan therefore needs named reviewers from inside the company alongside the cloud admin and the Organization Admin.